**In Claude Code's auto mode, who decides on something like `rm -rf "$DIR"/*`, where nobody knows the target until it runs?**

Sometimes the classifier does. In `auto` mode a classifier model reviews actions in your place, and in certain `auto` sessions it can approve or block some critical-path `rm` commands whose target Claude Code can't check ahead of time. Your `"$DIR"/*` command is an example of that kind. This doesn't hold for every session or every such command.

When the classifier doesn't make the call, Claude Code falls back to a default outcome set by the session's permission mode, which is either a prompt or a denial. In some modes, an ask rule or a `PermissionRequest` hook can change that default.